A reranking model, which scores retrieved candidates for relevance, can judge more precisely when it sees both a chunk and a description of that chunk's context. For that reason, the Python pipeline in the Claude Cookbook guide "Enhancing RAG with contextual retrieval" (September 13, 2024) does not send Cohere the bare chunk. It places the original text first and appends the generated context after `Context: `, drawing on the `original_content` and `contextualized_content` metadata fields of each search result `res`:

```python
f"{res['metadata']['original_content']}\n\nContext: {res['metadata']['contextualized_content']}"
```